A logistics company's finance lead, Tobias, has been asked to lower what the dispatch team spends on its AI model. The team fears that anything cheaper will do worse work, so he needs a statement that covers both quality and cost.

Anthropic makes such a statement about Claude Opus 5.5. According to the company, it performs at the level of Claude Fable 5.1 on most work, and it costs about 40% less to run than Claude Opus 5 on typical workloads. The two halves use different baselines: Fable 5.1 for performance and Opus 5 for cost. Both halves are also qualified. The performance claim covers "most work", not all of it, and the saving is approximate and applies to "typical workloads". Tobias should carry those qualifiers into his report and attribute the figures to Anthropic.